Protocol revision `2026-07-28` is the earliest Model Context Protocol revision under which a client can subscribe to upstream events through the official extension for that purpose. A recent enough revision isn't sufficient alone: explicit opt-in is needed on the server side and on the client side, using MCP's standard way of negotiating extensions. The reasoning behind the design is recorded in SEP-3415, while the modelcontextprotocol/ext-events repository holds the specification. This Beta extension, separate from the core specification, is MCP Events.